**Q: DocuGen isn't open to everyone yet, correct? You have to ask?**

Correct. The Claude marketplace listing for the Fibtec DocuGen plugin states: "DocuGen is in pilot: access is by request." In other words, the listing describes DocuGen as being at the pilot stage, and says that the way to get access is to ask for it. Note that the statement is about DocuGen itself, whose information the plugin displays. The plugin is a read-only tool for Claude Code that lets you check your DocuGen credit along with the status and delivery facts of your documentation sessions.